Potentially useful workarounds are meant to appear every time Claude helps a scientist troubleshoot a current project, regardless of whether the problem itself has an easy fix. This requirement uses the word "always" and is attached to the "Troubleshoot a Problem" option of scientific-problem-selection, a skill that Anthropic publishes in the bio-research plugin of its GitHub repository anthropics/knowledge-work-plugins.